**`HandleJsonCommand` in the Zoom plugin's Windows Video SDK example**

`HandleJsonCommand(const std::wstring& cmd)` is the receiving function of the JSON command pattern in the partner-built Zoom plugin's Windows Video SDK command channel example. It narrows the incoming wide string to a `std::string` and parses it from a `std::istringstream` with `Json::CharReaderBuilder` and `Json::parseFromStream`. Only when parsing succeeds does it read the type and data, here for a sample "position" message.

```cpp
void HandleJsonCommand(const std::wstring& cmd) {
    std::string narrowStr(cmd.begin(), cmd.end());
    
    Json::Value root;
    Json::CharReaderBuilder builder;
    std::istringstream stream(narrowStr);
    
    if (Json::parseFromStream(builder, stream, &root, nullptr)) {
        std::string type = root["type"].asString();
        Json::Value data = root["data"];
        
        if (type == "position") {
            int x = data["x"].asInt();
            int y = data["y"].asInt();
            // Handle position update
        }
    }
}
```